Fewer user profiles are possible on Claude Platform when an Enterprise Frontier Safeguards (EFS) offering is non-promptable, at the price of shared exposure, because restricting or banning the common profile hits all customers under it. Customers who store their own safety data and review their own Safety Cases stay outside the arrangement: they must be eligible, and you create an individual profile for each. Everyone else in the offering can sit under one user profile marked as non-promptable.